After connecting its Claude Platform organization to a partner's product through linked billing (in beta), a customer may want a different spend limit or may want to end the connection. Unlinking is allowed at any time, and the limit can be adjusted after the link is approved. Both actions are taken in the Claude Console, on the page named Linked platforms.